**Q: I'm new to MCP and comparing spec wording. The 2025-11-25 transport text says server messages "SHOULD relate" to the client's request. Did anyone suggest just leaving that alone?**

Yes, leaving it unchanged was one of the alternatives in SEP-2260, the Model Context Protocol proposal created 2026-02-16, and it was rejected. In the 2025-11-25 Streamable HTTP transport text, requests and notifications that a server sends before its response to a client POST **SHOULD** relate to the originating client request. SEP-2260 changed that word to **MUST** and barred `roots/list`, `sampling/createMessage` and `elicitation/create` from standalone GET streams, where notifications and pings remain allowed. Because the proposal is kept as a historical record, the current specification and changelog are the place to confirm present wording.